How does an engineering organization grow from one person to 80 while relying on Claude Code? Base44's experience with that question was taken up at Code w/ Claude 2026, in a talk organized around the phases of the company's growth and the patterns that belonged to each one. The session carries the title "From one person to 80: Scaling a hypergrowth engineering org with Claude Code".